A QA tester wants an agent to click through web pages but does not want it moving the mouse on her desktop. In the computer-use-best-practices reference implementation in anthropics/claude-quickstarts, two settings control this. `enable_computer_use_tools` supplies `computer`, `computer_batch` and `open_application`, which control the screen through pyautogui. `enable_browser_use_tools` supplies `browser` and `browser_batch`, which run on headless Playwright. Both default to `true`.

She turns off the first and leaves the second on, using the `CU_<FIELD_NAME>` environment variable override:

```bash
CU_ENABLE_COMPUTER_USE_TOOLS=false python -m computer_use \
  "Navigate to https://en.wikipedia.org/wiki/Special:Random three times, \
   take a screenshot each time, then summarize what you saw."
```

A colleague who only needs desktop apps would do the reverse with `CU_ENABLE_BROWSER_USE_TOOLS=false`. They cannot disable both, because at least one of the two must be on.